**Three values to collect before writing an AKS federation rule**

Writing an Anthropic federation rule for an Azure Kubernetes Service (AKS) pod on Entra Workload Identity takes three Azure values. They are the managed identity's object (principal) ID, the Microsoft Entra tenant ID, and, for v2.0 tokens, the audience app registration's client ID. The object ID becomes `oid` and the tenant ID becomes `tid`, both nested under `claims`, while the client ID becomes `audience` one level up. Together they form the rule's `match` block:

```json
"match": {"audience": "<APP_ID>", "claims": {"oid": "9f8e7d6c-1a2b-3c4d-5e6f-...", "tid": "<TENANT_ID>"}}
```